Polling the server and keeping an SSE connection open are the two ways a Model Context Protocol (MCP) client finds out about server-side updates today, as the responsible group's charter puts it. The planned alternative lets the server push a notification once new data exists, using a standardized callback such as a webhook or similar, with ordering guarantees defined for every transport. Specifying it is the stated goal of the MCP Tasks and Events Working Group.